**Microsoft SharePoint and OneDrive in Claude**

Microsoft SharePoint and OneDrive are two of the applications that Claude works with through Anthropic's Microsoft 365 connector, announced on October 16, 2025. With the connector in place, Claude can search and analyze documents across sites and libraries. The material ranges, in Anthropic's description, from project specifications to strategic plans. The user does not have to upload the files to Claude manually.